**After updating to Claude Code 2.1.286, my `/ultrareview` output has no browser link, and the `claude-api` skill's examples look different. What changed?**

Both differences are listed changes in Claude Code 2.1.286. The browser link was removed from the output of `/ultrareview` and also from the output of `claude ultrareview`, so neither form prints it now. Separately, the release changed the Managed Agents examples in the `claude-api` skill: those examples now create environments with limited networking. If you copy a Managed Agents example from that skill in 2.1.286, the environment it creates has limited networking.